After a university hackathon, a teaching assistant named Tomás tries to tear down the Claude Code Agent deployment his team used, but the delete will not complete. The team built it from the AWS CDK stack in Anthropic's archived riv2025-long-horizon-coding-agent-demo repository, made for the AWS re:Invent 2025 demo. The infrastructure README there explains that some resources might be retained, namely EFS (the persistent file storage) and ECR (the container image storage). These have to be deleted manually first, with all ECR images removed beforehand, and then `cdk destroy` is retried.

```bash
# EFS
aws efs delete-file-system --file-system-id fs-XXXXX

# ECR (delete all images first)
aws ecr delete-repository \
  --repository-name claude-code-dev \
  --force

# Then retry
cdk destroy
```

Tomás replaces `fs-XXXXX` with the ID of his own file system.